After every change Claude makes to her order-tracking service, Lina starts the server in a terminal, calls the endpoints by hand and pastes the errors back into the chat. She assumed that visual previews were only for websites.

The Code tab of Claude Desktop can do this loop for her. Claude starts a dev server, opens it in the Browser pane (the app's built-in browser) and verifies its own changes there. Frontend web apps work, and so do backend servers like Lina's: Claude can test API endpoints, look at server logs and iterate on the issues that turn up. She can ask for a preview whenever she likes, for example "preview the server and test the orders endpoint."

The exception is an SSH session, where Claude lacks the Browser pane's tools and cannot open the app there or verify its changes.